A log-analysis product runs very long agent investigations on self-hosted Claude Managed Agents on Kubernetes. The platform engineer plans to reuse the pre-upgrade server configuration untouched for a rollback, and worries about the largest investigations surviving.

The worry is justified. The old chart limits server memory to 4 GiB, and under that limit a session with a thread larger than 512 MiB ends permanently.

Before redeploying the old release, the engineer sets `server.resources.limits.memory` in the old server values file to the limit currently in use. That is `6Gi` unless the team changed it:

```yaml
server:
  resources:
    limits:
      memory: 6Gi
```

A team that runs a different limit puts its own figure there. This edit comes first, ahead of stopping the dispatcher and servers and deploying the old server chart.